**Q: My team uses Pact and PactFlow. Is there a Claude plugin that knows contract testing?**

Yes. Swagger Contract Testing is a plugin in the Claude marketplace, found at claude.com/marketplace/plugins/swagger-contract-testing. Its listing describes it as an expert assistant for PactFlow and Pact contract testing. The topics it names are consumer-driven contracts, provider verification, can-i-deploy, BDCT (short for Bi-Directional Contract Testing), the Drift CLI and OpenAPI spec parsing. Alongside that general help, the plugin includes specialized agents for two common jobs: reviewing pact tests that already exist and generating new ones. The marketplace page has an "Add to Claude" link.